**Reading organization setting changes in the Claude Compliance API**

The Claude Compliance API lists a tenant's activities at `GET /v1/compliance/activities`. One kind of activity in that feed, `ClaudeOrganizationSettingsUpdated`, reports changes to an organization's settings. It carries an `updates` array, and each entry in the array describes one setting. The entry's `type` names the setting, `previous_value` holds the value immediately before the change, and `current_value` holds the value immediately after it. Both value fields are optional, and either one can be null.

A null does not mean the same thing for every setting, as two boolean settings show.

The first is `member_usage_ring_enabled`, the setting that shows members a usage ring in the message box. When its `previous_value` is null, the organization had not set it, and that state reads as off. A move from null to `true` is therefore a move from off to on.

The second is `browser_captcha_attempts_enabled`, the setting that lets members have Claude try to get through websites' CAPTCHAs and other human checks in its browsers. A null `previous_value` again says that the organization had not set it, but here the consequence is that the default applied. The null alone does not equal `false`.

A related browser setting has an entry of its own. `browser_sign_in_code_lookup_enabled` tracks whether members can have Claude find one-time sign-in codes and offer them for approval in its browsers. Its before and after values are also boolean or null. Because CAPTCHA attempts and sign-in code lookup have separate `type` values, a change to one can be told apart from a change to the other.